# Worked example: auditing a long session with `getContextUsage()`

A developer using the TypeScript Agent SDK (`@anthropic-ai/claude-agent-sdk`) wants one log entry that names the costliest items in a session's context. `q` is the Query object returned by `query()`.

```typescript
const u = await q.getContextUsage();

function top<T extends { tokens: number }>(rows: T[]) {
  return [...rows].sort((a, b) => b.tokens - a.tokens)[0];
}

console.log({
  tool: top(u.mcpTools),
  agent: top(u.agents),
  memory: top(u.memoryFiles),
  skill: u.skills && top(u.skills.skillFrontmatter),
  skillsListed: u.skills && `${u.skills.includedSkills}/${u.skills.totalSkills}`,
  toolResults: u.messageBreakdown?.toolResultTokens,
});
```

The `tool` value is the most expensive MCP tool, identified by `name` and `serverName`, with `isLoaded` when that optional field is present. The `agent` value is the subagent with the most tokens, shown with its `agentType` and `source`. The `memory` value is the loaded memory file with the highest cost, along with its `path` and `type`.

Suppose `skillsListed` prints `9/12`. Twelve skills were discovered and nine made it into the skill listing, so three were left out. The `skill` value is drawn from the included skills. Its `tokens` figure measures the listing entry as Claude Code actually sends it, which may be shorter than that skill's full frontmatter.

The last line uses `?.` because `messageBreakdown` is optional. If `toolResultTokens` is large, the developer can read `toolCallsByType`, whose entries give `name`, `callTokens` and `resultTokens`. The same object also has `toolCallTokens`, `attachmentTokens`, `assistantMessageTokens`, `userMessageTokens`, `redirectedContextTokens` and `unattributedTokens`, plus `attachmentsByType` with `name` and `tokens`.